**Q: We're on an Enterprise plan and my company pushed Claude to my iPhone through Intune. I figured I could update it whenever I like, same as any app. Is that right?**

Not in your setup. Claude for Intune is the managed version of Claude for iOS for Enterprise plans, and when an organization installs it through Intune, the organization's IT team controls when the app updates. If the latest features aren't appearing for you, your IT team is the group to ask about timing.

The manual route you have in mind is how the regular Claude for iOS app is updated: open the App Store, tap "My Account" or your photo, scroll to pending updates, and tap "Update."